An advisor who has several plausible saved portfolios, or one older than the review period, is shown each by name and date and given three choices: analyze an existing one, save today's holdings as a new one, or leave the analytics out. The middle option carries the words "I can't delete it afterwards, and picking this is your OK to save it", so choosing it counts as agreement. A single current match needs no question, only a statement of which portfolio is being used. Claude receives these instructions from the portfolio-rebalance-review skill in Anthropic's Claude for Financial Advisors plugin.